An engineer on a game-localization tool is comparing how jobs behave when inference runs in different geographies. To save setup time, she tries to flip the location setting partway through an ongoing agent conversation.

Claude Managed Agents (beta) doesn't permit that change. The setting she wants is the `inference_geo` pin, which is part of the agent's model configuration, and the model configuration can't change mid-session.

Two moments are available for choosing it. She can set the pin when she saves the agent. Alternatively, she can set or clear it for a single session by passing a `model` override (`Model` in the C# and Go SDKs) when she creates that session. For her comparison, the override is the convenient route: she creates one session per variant, each with its own `model` override, including one that clears the pin.